A team migrating its data-pipeline repair agent to Claude Fable 5.2 has set `effort` and cleaned out old prompts. One developer proposes pasting every recommended prompt addition into the system prompt at once and shipping.

The remaining migration steps start with observation. The team runs its longest agentic tasks, the multi-step jobs with many tool calls, and notes five things: where Claude Fable 5.2 stops early, asks for approvals it doesn't need, goes quiet, delegates more than the task needs, or adds to existing code that they wanted restructured.

Next they apply the prompt text or advice for each behavior they actually observed. Changes go in one at a time, and for each one the team measures both its effect and its token cost on their own tasks. Suppose their runs show only silence and early stopping: they address one, measure, and then address the other.